`tool_use` blocks and `tool_result` responses are the two sides of handling Claude's tool calls on Claude Platform. The developer parses the `tool_use` blocks, which hold Claude's calls, and formats `tool_result` responses to give the outcome back. This handling falls to the developer in a manual loop. The SDK tool runner, in beta on every model, automates it by running tools when Claude calls them and handling the request/response cycle.